**The IHME GBD Connector for Claude**

The Global Burden of Disease study, usually shortened to GBD, is the work of the Institute for Health Metrics and Evaluation (IHME). A connector named IHME GBD, listed in the Claude marketplace at claude.com/marketplace/plugins/ihme-gbd, lets a person put questions about that study to Claude. Its subject matter is causes of death, disease burden and risk factors worldwide, and a question may concern any country, region, cause or risk factor. The marketplace listing characterizes the GBD study as "the largest and most comprehensive effort to quantify health loss across places and over time."

Figures that the connector returns come straight from the GBD database. The connector does not model values, and it does not generate new ones.

The data it can query falls into four groups:

1. Deaths, together with the measures abbreviated as DALYs, YLLs and YLDs.
2. Exposure to risk factors and the burden attributable to them.
3. Life expectancy, healthy life expectancy (HALE), child mortality, population and fertility.
4. Detailed data on injuries, impairments and pathogens.

For comparisons that involve development, the connector supplies context from the Socio-demographic Index (SDI).

IHME has other ways to reach the same data, namely GBD Compare and the Results Tool. According to the listing, the connector is a fast, conversational front-end for exploring GBD data, and it complements those two IHME tools rather than replacing them.